Storing a million tokens for later reuse on Claude Opus 5.5 (`claude-opus-5-5`) costs $5.00 with the 5-minute duration or $8.00 with the 1-hour duration, while reading them back costs $0.20. These amounts follow from its $4.00 input list price (output lists at $20.00 per million) and the Claude API's prompt caching multipliers: 1.25x and 2x for the two cache write durations, and 0.05x for cache reads. The 0.05x read figure belongs to Opus 5.5, and other models can have a different one.